A fitness-studio newsletter tool writes monthly emails for gyms, and one gym owner reports an odd paragraph. The on-call developer has a list of message IDs from Claude but nothing showing which gym each one belongs to.

The tool uses Enterprise Frontier Safeguards (EFS) on Claude Platform with one user profile covering the whole application, the path for a platform that answers No to the question about its end users and holds the key and bucket. Every request carries the same value in the `anthropic-user-profile-id` header, so the user profile doesn't tell one customer from another.

The fix belongs in the tool's own logging. For each message, it should record the ID that it uses for the customer together with the message ID. With the gym's ID stored beside each message ID, the developer can find the messages for any given gym.